Design, a plugin in the Claude Marketplace, lists UX writing among the things it can be used for. The example prompt that its listing attaches to this use is "Write microcopy for our checkout flow error states". In that example, the plugin is asked for the wording that accompanies errors in a checkout flow.